**What does Humach do, and how is it using Claude?**

Humach provides customer experience (CX) solutions and has worked in that field for over 35 years. The name stands for "humans + machines." The company uses Claude, accessed through Amazon Bedrock, to power AI-assisted agents and digital workers that handle customer interactions across multiple channels. Anthropic's customer case study on Humach says that building on Claude in Amazon Bedrock let the company create a comprehensive, one-stop solution for customer experience management.